**Missing personal claims usually point to the authorization request**

When an ID token from the beta sign-in with Claude feature lacks the account's address, check what the authorization request asked for. The claim carrying the address (`email`) and the one about its verification (`email_verified`) both depend on the `email` scope. A missing full name has two possible causes: the Claude account has no name, or the request left out the scope that `name` depends on, which is `profile`.